`scope.type` guards access to `scope.user_id` in Python SDK code that prints rows from Claude Enterprise's Spend Limits API. The loop reads the user ID only when the type is `"user"`, substitutes the word `"unlimited"` for members who have no limit, and prints spend against the monthly limit:

```python
client = anthropic.Anthropic()

effective_limits = client.beta.organization.spend_limits.effective.list(limit=20)

for effective_limit in effective_limits:
    scope = effective_limit.scope
    if scope.type == "user":
        amount = effective_limit.amount or "unlimited"
        print(f"{scope.user_id}: {effective_limit.period_to_date_spend} of {amount}")
```

The call lives in the SDK's beta namespace.